**Checklist: why a security-guidance review layer skips**

*Question:* I support a team using the security-guidance plugin in Claude Code, and I keep hearing "the security review didn't run." What are the usual suspects?

*Answer:* Three causes are common, and each affects a different part of the plugin:

1. **No git repository.** The end-of-turn and commit reviews need git state, so they skip when the directory isn't a repository.
2. **No model access.** A session lacking both Anthropic authentication and a configured third-party provider gets only the per-edit pattern check, because the model-backed reviews skip.
3. **PyYAML won't import.** A `security-patterns.yaml` file is then ignored. Have the developer use `security-patterns.json`.

Ask people to start with `~/.claude/security/log.txt`, where the plugin writes its runtime diagnostics.